# Covering for a colleague who uses a personal Claude Tag channel: questions and answers

Some people run their work from a Slack channel set up for themselves and Claude Tag, the Claude that works in Slack. Such a channel can stand in for its owner during time off. These answers are for the teammates left behind.

**What did my colleague set up before leaving?**
They posted a single handoff message in the channel and pinned it. They also told Claude to answer questions from that message and to pause the channel's standing work, which is the set of routines that post there on a schedule.

**How do I find the channel?**
Look at the person's Slack status or out-of-office reply. Anyone using a channel for coverage should mention it there if they set one.

**How do I learn where a project stands, or who owns it?**
Tag `@Claude` in that channel and ask, for example:

```text
@Claude where does the billing migration stand, and who owns it this week?
```

**What is the answer based on?**
Claude draws on three things: the pinned handoff message, the channel's history, and channel memory, which is what Claude has learned in that channel and carries into later threads.

**A paused routine would help me right now. Must I wait for the owner?**
No. Listing, editing, and disabling a channel's standing work is open to everyone in the channel. If covering the work requires a routine such as a weekly digest, you can turn it back on before your colleague returns.